**Our SSO is on the public internet, so I thought OAuth for a tunneled MCP server in Claude Enterprise couldn't fail. It does. We do restrict it by source IP, if that matters.**

It matters. A public authorization server still breaks sign-in when its source-IP allowlist blocks Anthropic's outbound IP addresses.

By default, Claude gets the OAuth URLs from two metadata documents: the authorization server's metadata and the MCP server's `/.well-known/oauth-protected-resource`. Sign-in then fails in your situation, and also when a private authorization server lists internal hostnames, which is usual for private ones.

Either failure is solved by one of two methods. **Tunnel OAuth configuration** stores the URLs in a connector setting. **Split metadata** lists one hostname for browsers and a tunnel hostname for Claude in the documents. Route the authorization server through the MCP tunnel, then complete only the method that you pick.